Rafael's infrastructure team at a telecom company points Claude Code at a different endpoint through an environment variable. He then publishes new rules from the claude.ai admin console and assumes they top everything else on the developers' machines.

That assumption needs checking. Remote settings, delivered from claude.ai as server-managed settings or by a Claude apps gateway, are the highest-ranked source of Claude Code managed settings, above MDM or OS-level policies, managed settings files and the HKCU registry. When a provider or `ANTHROPIC_BASE_URL` is set, however, Claude Code may skip the remote source.

Rafael should check the fetch outcome on one affected machine to see whether the remote source applies there. Under the default `managedSourcesBehavior` value, `"first-wins"`, running `/status` in Claude Code also shows which managed source was used and which were skipped.